**`overloaded_error` in Claude API streaming**

`overloaded_error` is an error event that the Claude API may send within a streaming response during periods of high usage. Its counterpart in a non-streaming context is HTTP error code 529, so the two are signals of the same overload condition in different response modes. This description comes from the evaluation data of the Claude Cookbook guide "Retrieval augmented generation," published July 2, 2024.